A junior planner drafting meeting notes knows a fund will ask a household for money next month. He is tempted to knock that amount off the cash line now, so the number looks realistic.

The `alts-brief` skill, from Anthropic's Claude for Financial Advisors plugin, rules that out in the brief it produces. A capital call that is upcoming has not cleared. Claude is told never to describe it as funded and never to subtract it from the cash balance the brief reports, because that balance is the figure the platform returned.

The comparison the planner wants still happens, in one set place. Step 4's first flag, "Cash needed for upcoming calls", weighs the upcoming calls against the household's cash and shows the comparison there.